**Questions and Answers: Plugin Lists in the Claude Marketplace**

*How does the Claude Marketplace highlight plugins?*
It shows two lists of plugins, the connections that link apps, data and tools to Claude. "Most popular" holds the plugins that teams reach for first. "Trending now" holds "Fast-growing plugins this week."

*Which plugins are listed as most popular?*
In the order shown, they are Google Drive, Gmail, Google Calendar, Microsoft 365, Canva, Slack, Notion, Atlassian, Figma and Supabase.

*What has appeared under "Trending now"?*
Goony was listed there as fast-growing. It plans a user's whole week from their chat with Claude, covering classes, deadlines, gym, shifts and plans with friends.

*Which popular plugins relate to design?*
Canva and Figma do. The Canva plugin can search, create, autofill and export Canva designs. The Figma plugin's listing says it takes Figma context and generates diagrams and better code from it.

*What do the Slack and Notion plugins do?*
Slack's plugin sends messages, creates canvases and fetches Slack data. Notion's links a Notion workspace to Claude for searching, updating and powering workflows across tools.

*Is there a popular plugin for databases?*
Supabase fills that role. Its plugin manages databases, and it also manages authentication and storage.

*Where does Salesforce fit?*
Salesforce is not among the ten names on the "Most popular" list. The marketplace features Salesforce in Claude as its own item, with the description "Bring Salesforce data and intelligence into every conversation."